**Why the bind address outweighs the token's value**

Reloading the MCP Inspector v2 page or opening it from a bookmark continues to work because the served HTML contains the API token. The cost is that whoever can fetch `GET /` can also read that token. Controlling who reaches the page, through the address the backend binds, is therefore the more important decision. Choosing your own value through `MCP_INSPECTOR_API_TOKEN` offers no help, because it appears in the page in the same way.